**Can type definitions change in a non-breaking release of the `anthropic` gem?**

*We type-check our Ruby code with Sorbet. If I take an update to the Anthropic Ruby SDK that isn't a major version, are the type signatures guaranteed to stay frozen?*

They aren't. The package follows SemVer (semantic versioning) conventions, and it classifies improvements to its `*.rbi` and `*.rbs` type definitions as non-breaking changes. Those files are non-runtime: RBI files are the definitions used with Sorbet, and RBS is the other type format that the gem ships.

An improved signature can therefore arrive without a new major version. Since your team type-checks against these definitions, rerun the checker after updating the gem, whatever the size of the version change.